Before wiring up storage, the developer of a ferry operator's passenger-help bot wants a realistic fixture for unit tests: the exact thing Claude sends when it wants to open a saved note.

With the memory tool, that request is a `tool_use` block. It carries an `id`, a `name` set to `"memory"`, and an `input` object. For a `view` call, `input` contains two fields: `command` names the operation and `path` says what to look at. A fixture for reading a file looks like this:

```json
{
  "type": "tool_use",
  "id": "toolu_01D5E6F7G8H9I0J1K2L3M4N5",
  "name": "memory",
  "input": {
    "command": "view",
    "path": "/memories/customer_service_guidelines.xml"
  }
}
```

Listing the directory uses the same shape with `"path": "/memories"`. The block is only a request, since the tool is client-side, so the tests should confirm that the bot's handler performs the read itself and refuses paths outside `/memories`.